Deleted email folders, voicemails and personal phones or laptops used for company business (BYOD) all fall under the preservation obligation, and so do paper documents. Sent and archived email, Slack, Teams and other messaging platforms, shared drives and cloud storage, and calendar entries and meeting notes are covered as well. Employees who receive a litigation hold learn this from the default notice template of the legal-hold skill, which belongs to the litigation-legal plugin in Anthropic's claude-for-legal GitHub repository.